**Why Zoom Video SDK callbacks never fire on Windows**

Ninety-nine percent of issues is the share that the Zoom plugin's `video-sdk/windows` skill assigns to one omission. When a C++ app built on the Zoom Video SDK for Windows finds that its callbacks do not fire, the skill's diagnosis is that the app has no Windows message loop. This symptom ranks first among the critical issues the skill lists. The Zoom plugin is a partner-built Claude plugin in anthropics/knowledge-work-plugins on GitHub, and it sends developers with this problem to its Windows Message Loop Guide.